Every prospect on a list can share the same 4-message structure while still getting a first message of its own. Each opener draws on that company's own trigger, such as a Facilities Manager posting or a second location opened in February, with no shared opener and no merge-field templating. Where no trigger turns up for a company, its first message is a shorter, honest cold intro. This is how the sample batch output in the outreach-composer skill, from Anthropic's Small Business plugin, handles personalization across 12 prospects.